**Troubleshooting Claude Haiku 5.5**

These entries apply to Claude Haiku 5.5, model ID `claude-haiku-5-5` on the Claude API.

**A short prompt is not being cached.**
Check its length in tokens. Prompt caching on Claude Haiku 5.5 applies only to prompts of at least 512 tokens. Count with this model in mind: its tokenizer is the newer one shared with Claude 4.7 and later models, and the same text counts as approximately 30 percent more tokens than on Claude Haiku 4.5.

**The model thinks although the request never asked it to.**
This is expected. Adaptive thinking, in which Claude Haiku 5.5 determines on its own when thinking is needed and how much of it to do, is the default behavior.

**A task needs more than 128K output tokens.**
The synchronous Messages API caps Claude Haiku 5.5 at 128K output tokens. A higher ceiling of 300k exists in beta, under two conditions together: the request goes through the Message Batches API, and it carries the `output-300k-2026-03-24` beta header. If a batch job is not getting the larger limit, verify that the header is present and spelled exactly.

**Responses arrive more slowly than wanted.**
Latency varies with prompt length, output length, and thinking effort. Remedies include selecting a model and effort level that fit the task, reshaping the prompt, and streaming the output.

**It is unclear which limits the application should enforce.**
Query the Models API, which reports a model's limits and capabilities programmatically, and compare its answer for Claude Haiku 5.5 with the numbers in your configuration.